**Scope analysis in `subpoena-triage`**

The scope and relevance analysis of the `subpoena-triage` skill, part of the litigation-legal plugin in Anthropic's claude-for-legal repository, asks three questions. Do the requested categories map to documents the company plausibly has? Is any category a fishing expedition, meaning overbroad and untethered to the claims or defenses of the underlying case? What place-of-compliance or geographic limits apply under the rule researched for the forum? The skill notes that those limits differ for trial, document and deposition subpoenas.